After moving runners from a plain server into Kubernetes, Luis noticed that his end-of-session upload no longer survives when a runner is forced to quit. On the old server it usually carried on alone.

The upload is a `post-session` hook on a Claude Code self-hosted runner (public beta on Team and Enterprise plans). In the Kubernetes and Docker Compose recipes, the runner is the container's PID 1, so its exit ends the container and the hook with it. Under systemd's default `KillMode=control-group`, the cgroup-wide kill reaches the hook too. In both setups, a forced runner exit should be treated as fatal to a running hook, and the grace period is what to rely on.

Luis stops sending extra signals during a drain and sets a grace period above the 80 seconds that a runner needs at defaults:

```yaml
terminationGracePeriodSeconds: 90
```